# Worked Example: An Interrupted Agent Session and the Role of MCP

Consider an employee who is partway through a long task with an AI agent when the network glitches. The employee then takes a break, and the system restarts before the work resumes. All three events are interruptions that Accenture listed in Anthropic's 2026 State of AI Agents report, where it called resilience the technical challenge for conversational AI.

**On a traditional stateless system.** Accenture said such systems are optimized for scalability but lose context when disrupted. In this case, the context built up before the glitch would be lost.

**What Accenture said is needed.** The interaction should tolerate the interruptions and maintain continuity, picking up again the way a conversation between people naturally does.

**What Accenture was building.** The report said Accenture's Center for Advanced AI was building infrastructure on Model Context Protocol (MCP) for stateful, resilient AI communication. Its features included resumability, redelivery and direct LLM (large language model) sampling. The aim was for agents to work seamlessly across platforms while keeping progress and context, which is what the employee in this example would need.

**Where else MCP appears.** Boston Consulting Group (BCG) mentioned MCP in the same report for a different purpose, reach rather than continuity. It predicted that more agent-ready infrastructure, like remote MCP servers, will emerge and make broader ecosystems accessible to agents. BCG also expected consumer contexts to see the first reliable agent-to-agent workflows ahead of enterprise deployment. For the employee's company, BCG's forecast implies work of its own: streamlining and integrating data, designing its own agent ecosystem, and implementing change programs across people, technology and AI.